Marcus builds an internal dashboard for a logistics company that lists teams appearing and disappearing in its Claude organization. New teams show up with names, but for removed teams his name column stays empty, and he assumes his parser is broken.

The parser is fine. In the Claude Compliance API activity feed, `group_created` and `group_deleted` record a group being created or deleted, whether an RBAC (role-based access control) admin did it or SCIM provisioning did. The two entries differ: `group_created` carries both `group_id` and `group_name`, while `group_deleted` carries only the tagged `group_id` of the deleted group and has no `group_name` field.

```
GET /v1/compliance/activities?activity_types[]=group_created&activity_types[]=group_deleted
```

To label a deletion, Marcus can store the `group_name` from each `group_created` entry and look it up by `group_id`. That gives the name the group was created with.